**Q: All I want is a beta system message saying "Be brief." in Go. `NewBetaTextBlock` worked for that before I bumped the Claude SDK to v2. What changed?**

The block type that `NewBetaSystemMessage` accepts. In the Go SDK v2, `BetaSystemMessageParam.Content` is a `[]BetaSystemMessageParamContentUnion`, and the helper takes blocks of that union type. It covers three kinds of block: `text`, `tool_addition` and `tool_removal`. For text, set the `OfText` field to a `BetaTextBlockParam` pointer, and pass that block to `NewBetaSystemMessage`:

```go
// Block in v1
anthropic.NewBetaTextBlock("Be brief.")

// Block in v2
anthropic.BetaSystemMessageParamContentUnion{OfText: &anthropic.BetaTextBlockParam{Text: "Be brief."}}
```

The non-beta `SystemMessageParam.Content` is simpler, a `[]TextBlockParam`.